# Troubleshooting MCP skills in Claude Code: names and prompts

MCP skills are skills that an MCP server provides to Claude Code (v2.1.331 or later, and v2.1.347 or later for claude.ai connectors). These entries cover unexpected names and unexpected approval prompts.

### My connector's skill isn't named `docs:pdf`

Skills from connector and plugin servers carry a prefix on the server part of the `<server>:<skill>` name. In the terminal, a connector named Docs yields `claude_ai_Docs:pdf`. A `docs` server from the plugin `my-plugin` yields `plugin_my-plugin_docs:pdf`. If the server's name has spaces or punctuation, expect `_` in their place, except that `-` is kept.

### I chose **Allow this version**, and the prompt came back

Two causes are worth checking:

* **The skill's files changed.** The terminal's **Allow this version** choice skips the prompt and the auto mode classifier only until that happens.
* **You are in plan mode.** Plan mode shows the prompt for allowed versions as well.

An ask rule or the **Restrict to Always ask** option would also explain it, since either one requires approval each time Claude loads a skill.

### A skill loaded in plan mode with no prompt

When neither an ask rule nor **Restrict to Always ask** is in place, a skill can load without a prompt in plan mode in terminal sessions where bypass is available. A skill can also load without approval when you type its command or send it over Remote Control.

### I allowed a version and want to undo it

Run `/permissions` and delete the rule for that approval.

### I don't see **Allow this version**

It is a terminal option, and the prompt doesn't always show it.